A company sells a customer-support assistant built on Claude, and its own engineers now use Claude in a separate organization reserved for staff. An admin linked that internal organization, turned on the safeguards the security lead asked for in a new workspace, and wants proof that the configuration works before announcing it.

The feature in play is Enterprise Frontier Safeguards (EFS), which is in beta. Verification for an internal organization uses the "Check your setup" procedure in the EFS setup guide, so the admin should follow that procedure.

It comes last in the sequence. First, create or link the internal organization. Second, if the Verification Portal says it copies zero data retention to the new organization, wait until Legacy ZDR is on. Third, set up EFS in a new workspace. Then run "Check your setup". An organization created in the portal needs its own credits or a contract before sending requests.